"Can view" is the read-only admin permission level in a Claude Enterprise custom role, set per area on the Permissions tab of the role editor. A member with it sees the same pages and settings as someone who can manage that area, but every control is disabled or shown as read-only. The level is intended for compliance reviewers, finance auditors, security teams, and anyone else who needs to see the configuration without changing it. It applies only to members whose role is "Custom."